`s3:GetObject`, `s3:ListBucket` and `kms:Decrypt` are the permissions a customer's users need, in their own IAM policies, to read transcripts and review files in an Enterprise Frontier Safeguards (EFS) bucket. Scope `s3:GetObject` to `transcripts/`, `review-cases/`, `review-responses/`, `review-summaries/` and `review-notices/`, limit `s3:ListBucket` to those folders with an `s3:prefix` condition, and grant `kms:Decrypt` on the bucket's key. Earlier versions also need `s3:GetObjectVersion` and `s3:ListBucketVersions` under the same limits. Grant no S3 access to other folders, as that key encrypts retained data too.